`order_by=updated_at` changes how the Compliance API meters a request to list remote sessions, which are sessions that run in the cloud. Once the shared limit lets such a request through, it also counts against a lower limit reserved for that order. The response's `anthropic-ratelimit-requests-*` headers then refer to one of these two limits: the one that refused the request if there was a refusal, or else the one of the two with fewer requests left.